**Q: Which tools does the Yelp plugin for Claude expose? I'm guessing just a single search tool.**

Your guess is correct. The Yelp plugin's listing in the Claude marketplace shows one entry under its Tools heading:

```
yelp_search_local_businesses
```

No other tool appears in that list. The name matches the plugin's core function as described on the page, which is searching for local businesses and viewing results powered by Yelp. The listing also describes requesting quotes from service pros, booking tables on Yelp at supported restaurants and opening business pages on Yelp, but it names no separate tools for those actions.